Which files, under what rules, reported in what shape? A subagent in Claude Managed Agents (beta) has no way to recover those answers from the coordinator's conversation, because it cannot see it. Take a verifier that checks extracted JSON against original documents: it needs the input and output paths, the conditions to enforce, and a description of how to present corrections. All three go into the task that the coordinator, the delegating agent in a multiagent session, writes for it.